To find unreleased character art inside documents that staff upload to Claude, a toy maker's server has to read the actual bytes. Its web proxy, however, rejects large request bodies.

The setting involved is **Send file content**, part of the beta file checks in Inference hooks for Claude Enterprise. It is off by default and can be turned on only while **Check files** is on. It adds the whole file to each file frame, the message sent to the AI security server for a checked file, where the upload route can send it. That content can include parts the app doesn't show.

The switch suits only a server that needs the bytes, as this one does. The developer either makes the server accept request bodies up to 64 MiB or lowers **Largest file size (MB)** until file frames fit.